# Change review: browser sign-in for Claude Code with in-app Workforce Identity

**Proposed change.** The organization manages Claude Code in the terminal from the Enterprise Admin Console. Its in-app Workforce Identity connection uses the sign-in flow `broker`, the operating system's Microsoft Entra identity broker. The author plans to turn on **Allow Claude Code to sign in with the browser instead of the Entra broker**.

> "Developers will notice nothing."

That is wrong. In Claude Code 2.1.345 or later, each prompt is refused until the developer signs in with `/login`, and their own Google Cloud credentials no longer sign model requests. Please also list the computers whose managed settings set a cloud credential, since those keep it.

> "Conditional Access works for Claude Desktop, so it will work here."

The broker always carries the device identity claim, while a browser carries it only when integrated with device identity. If policies check the device, developers' browsers must be set up to identify it. A policy that requires token protection can't be met by a browser at all. Confirm as well whether the tenant requires consent for `offline_access`.

> "We will turn on **Omit offline_access** so no refresh token is stored."

That is the right field on the **Connection** page. If **Scopes** is filled in, `offline_access` has to come out of it too, and **Scopes** also applies to Claude Desktop. **Omit offline_access** leaves Claude Desktop's sign-in unchanged while the flow is `broker`. Tell developers they will sign in again at each token expiry.

> "Rollback: turn the switch off."

That step is incomplete. The earlier behavior returns when each developer next starts Claude Code, but nothing is revoked and the stored sign-in stays. Add `claude auth logout` for developers to run.